Two old habits live in the code of a wine importer's tasting-note extractor. Requests give the model a fixed token allowance for reasoning, and they begin the assistant's reply with an opening brace to coax out JSON. Leonie suspects that both will matter when she upgrades.

The `migrate` subcommand of the `claude-api` skill, bundled with Claude Code, covers both. It counts the fixed thinking budget as a breaking parameter change and rewrites it:

```text
thinking: {type: "enabled", budget_tokens: N}
→ thinking: {type: "adaptive"}
```

The opening-brace trick is called assistant-message prefill, meaning the code writes the start of the assistant's turn. Where applicable, the skill replaces prefill patterns with structured outputs. Leonie starts the run with `/claude-api migrate this project to the latest Claude Opus model`, and the skill explains each conversion as it makes it.